**Ultipa in the Claude Marketplace**

Ultipa is a listing in the Claude marketplace, found at claude.com/marketplace/plugins/ultipa. Its purpose is to let people manage Ultipa Cloud instances from Claude and to run GQL graph queries, algorithms, backups, and metrics from the same place.

Technically, the plugin is a Model Context Protocol (MCP) server, a program that offers Claude a set of named tools it can call. The server is not limited to the hosted service. It works with Ultipa Cloud, and it also works with any Ultipa GQLDB instance that is self-managed.

The listing describes four areas of work, all carried out through natural language. Users can provision instances and operate them. They can run GQL queries and graph algorithms. They can manage backups and firewall rules. Finally, they can view metrics and billing.

Among the tools named on the listing, four concern the account and its status, as opposed to creating or changing an instance:

- `get_account`
- `get_enterprise_status`
- `get_trial_status`
- `get_operations_lock`

Each of these names begins with `get_`. A request about the account, about enterprise status, about trial status, or about the operations lock corresponds to one of these four. They sit alongside the server's other tools, which the listing enumerates under the same heading and which cover instance lookup, instance operation, monitoring, and administration.